**Reading background session state from code**

Say you are writing a tool that needs to know the state of your Claude Code background sessions, the ones shown in agent view, which is in research preview. The files in `~/.claude/jobs/` are not the thing to read for this. Have your program run the agent view command with the `--json` flag, `claude agents --json`, and take session state from there.